**Singular, plural and `Reveal`: how read actions are named**

Read permissions on Claude Platform on AWS are IAM actions in the `aws-external-anthropic` namespace, and their grammar usually follows the route. A `GET` on a collection takes `List` with a plural noun. A `GET` on one ID takes `Get` with a singular noun.

Four resources show the pair: `ListModels` for `/v1/models` and `GetModel` for `/v1/models/{id}`, `ListUserProfiles` for `/v1/user_profiles` and `GetUserProfile` for `/v1/user_profiles/{id}`, `ListAgents` for `/v1/agents` and `GetAgent` for `/v1/agents/{id}`, `ListSessions` for `/v1/sessions` and `GetSession` for `/v1/sessions/{id}`. `ListFiles` (`/v1/files`), `ListSkills` (`/v1/skills`) and `ListBatchInferences` (`/v1/messages/batches`) are further plurals. CloudTrail, which labels each action a Data event (data plane) or a Management event (control plane), treats all of these as Data events. `GetWorkspace` (`/v1/organizations/workspaces/{id}`) and `GetKey` (`/v1/organizations/external_keys/{id}`) share the singular form but are Management events.

Telemetry destinations keep the grammar and differ in scope. `ListAccountTelemetryDestinations` reads `/v1/organizations/telemetry_destinations`, `GetAccountTelemetryDestination` reads `.../{id}`, and `ListAccountTelemetryDestinationWorkspaces` reads `.../{id}/workspaces`. These three are account-scoped, as is `TestAccountTelemetryDestination` for `POST .../{id}/test`. A workspace ARN has no effect on them, so their statement uses `Resource: "*"`.

Compliance review departs from the grammar. Its `GET` routes use the verb `Reveal`: `RevealAccountComplianceReviewCases` serves both `/v1/compliance/review/cases` and `/v1/compliance/review/cases/{id}`, `RevealAccountComplianceReviewNotices` serves `/v1/compliance/review/notices`, and `RevealAccountComplianceReviewItem` serves `/v1/compliance/review/items/{id}`. All three are Management events, and their names match neither `Get*` nor `List*`.